**We're migrating from the Claude API to Amazon Bedrock. I assumed the 30-day retention rule was an Anthropic-API-only thing?**

That assumption is wrong. Covered Models (Claude Opus 5.6, plus Claude Fable and Claude Mythos 5, 5.1 and 5.2) require 30-day data retention unless your organization qualifies for zero data retention with them, and the requirement applies wherever they are offered.

What changes with the platform is where the retained data lives:

- **Claude API and Claude Platform on AWS:** Anthropic handles it.
- **Amazon Bedrock and Google Cloud's Agent Platform:** it stays within your cloud provider's environment.

For your move, follow Amazon Bedrock's documentation for the enablement steps. Note that Claude Platform on AWS and Amazon Bedrock land on opposite sides of this split.